**First step before creating a Python MCP server project**

Creating the project, making a virtual environment and adding dependencies for the Model Context Protocol (MCP) Python weather server all rely on one command-line tool. Windows users get it through PowerShell:

```powershell
powershell -ExecutionPolicy ByPass -c "irm https://astral.sh/uv/install.ps1 | iex"
```

On macOS or Linux, a shell script fetched with `curl` does the job:

```bash
curl -LsSf https://astral.sh/uv/install.sh | sh
```

Either command installs `uv`. A terminal restart has to follow the installation to make sure the new command is recognized.